Each sandbox gets 2,000 lines of logged network decisions in NVIDIA OpenShell, held only in the gateway's memory. A gateway restart or deleting the sandbox wipes them, and the final half second before a stop does not survive. Denied file access leaves no entry at all. Anyone running the claude-quickstarts demo for Claude Managed Agents who needs lasting records can find durable export covered in OpenShell's logging docs. These limits apply to the OpenShell network log.